**One tokenizer across the Claude Fable and Claude Mythos models**

A tokenizer converts text into the tokens that a model reads, and the same text can yield different totals under different tokenizers. Claude Opus 4.7 introduced a tokenizer that six Fable and Mythos models share: Claude Fable 5.2, Claude Mythos 5.2, Claude Fable 5.1, Claude Mythos 5.1, Claude Fable 5 and Claude Mythos 5. A given prompt therefore has an identical token count on each of the six.

The comparison with older models comes out differently. Relative to models before Claude Opus 4.7, a prompt on any of these six measures about 30 percent higher. That percentage is approximate, since the content determines the exact increase. It has practical weight because usage and billing on the six models are based on the newer tokenizer's counts.

For a team migrating from a model that predates Claude Opus 4.7, previously recorded counts are the wrong basis for cost estimates and for judging whether prompts fit the context window. The prompts need a fresh count under the ID of the destination model, for example `"claude-fable-5-2"`.

The Claude API's token counting endpoint makes the remeasurement direct, because it applies the tokenizer of the `model` named in the request. Submitting one request twice, first with the model in use today and then with the intended replacement, yields two `input_tokens` values. The gap between them is the tokenizer difference for that particular workload, which is more specific than the rough 30 percent figure. A move between two of the six, such as from Claude Fable 5.1 to Claude Fable 5.2, stays within one tokenizer and leaves a prompt's count the same.